A release job on Claude Models on Google Cloud (Anthropic managed) adds a skill version with `POST /v1/skills/{skill_id}/versions` and removes an old one with `DELETE /v1/skills/{skill_id}/versions/{version}`. Which IAM permissions apply? It is tempting to answer `skills.create` and `skills.delete`, but those cover only `POST /v1/skills` and `DELETE /v1/skills/{skill_id}`, respectively. Both of the job's calls need `skills.update`.